Version 0.3.0 of anthropic-java-aws, a module of the Anthropic Java SDK, was released on 2026-05-11. Among its features, this release added an AWS client for Claude Platform on AWS. The change was recorded under the aws scope of the module's changelog with the wording "Add AWS client for Claude Platform on AWS."